**Top-level `input_tokens` and `output_tokens` on a compaction response**

The top-level `input_tokens` and `output_tokens` fields in `usage` are both zero on a response to an on-demand compaction request. On-demand compaction is a Claude Messages API beta (header `compact-2026-09-04`) in which a request with the `compaction` parameter returns a conversation summary, so no reply is generated and those two fields have nothing to report. The summarization call's usage is recorded in `usage.iterations`. Code that totals a conversation's consumption should sum across `usage.iterations` and not rely on the top-level fields.